The greeting prompt is the last check in the MCP tunnels quickstart for Claude Platform, where MCP tunnels are in research preview. An MCP tunnel lets Claude call a private MCP server that listens on no public port. In a Claude Console session whose agent is attached to the tunnel, send:

> Use the hello tool to greet tunnel.

`hello` is the tool defined in the sample server, `hello_server.py`. The session should display a tool call and, after it, the result of that call. Once both appear, the tunnel counts as verified end to end and the quickstart is complete.